A hobbyist experimenting in a throwaway repository wants several Claude Code tasks to run overnight without stopping for approval.

That calls for `bypassPermissions` mode, set as a default when opening agent view, the research preview for dispatching background sessions. These two commands are equivalent, because the first flag is shorthand for the second:

```bash
claude agents --dangerously-skip-permissions
claude agents --permission-mode bypassPermissions
```

The mode lets a session nobody is watching act without approval, so a background session started in it needs the user's acceptance of the bypass disclaimer on record. Either flag shows the disclaimer if the hobbyist hasn't accepted it before. Accepting applies `bypassPermissions` to the sessions launched from that view, so every task dispatched from it will be able to act unsupervised.